Anthropic's release workflow signs three artifacts for Claude Enterprise MCP tunnels: the Helm chart, the `tunnel-gateway` image (the proxy), and the `tunnel-client` image. Helm, Argo CD, and Docker don't check these signatures. The engineer therefore checks them separately, with cosign 3 or later, before each install or upgrade of the tunnel stack.